**Flag the failure and attach the picture in one error?**

*My browser-testing tool (Anthropic TypeScript SDK, beta tool helpers) captures a screenshot when checkout breaks. I planned to throw a `ToolError` holding a text block plus an image block. Fine?*

That combination won't be accepted. The Claude API rejects a tool error result unless its content is a string or text blocks, and an image block falls outside that.

Choose based on what the model needs. If a written explanation is enough, throw `ToolError` from `run` with a string or text blocks. If the model should see the broken checkout page, don't throw. Return the image from `run`:

```typescript
return [
  {
    type: "image",
    source: { type: "base64", data: result.screenshot, media_type: "image/png" }
  }
];
```

`result.screenshot` holds your base64 PNG data.